A Java collection job sees a Managed Agents session go idle, lists its files at once, and finds fewer outputs than the agent wrote. Timing can explain the gap. Output files may need a few seconds after the idle status before they appear in the list, so an early result should not be treated as the final set. The call affected in the Anthropic Java SDK is the beta method `client.beta().files().list(...)`, built with `.scopeId(session.id())` and `.addBeta("managed-agents-2026-04-01")`.